**How precisely a form field is defined for Canopy**

A text field that stands 36px tall, carries 8px 12px of padding and has 6px rounded corners leaves little to interpretation. At rest its border is 1px solid #E5E1DB, and when focused it takes an amber #D4A373 border with a 2px ring. These exact values, like similar ones for other components, come from the specification for Canopy, a JIRA-like app. That specification is `prompts/canopy/BUILD_PLAN.md`, kept in `anthropics/riv2025-long-horizon-coding-agent-demo`, a repository made for the AWS re:Invent 2025 demo that is archived and no longer maintained.